**Q: Piloted the admin console with a test org. Those same laptops have now signed in to our production org, automatic import is on, and none of the old Claude Desktop work came over. Bug?**

That's expected behavior. Once a Claude Desktop device has migrated into one Enterprise Admin Console organization, it won't migrate a second time into another, and a test organization counts. Your pilot laptops used up their automatic migration when they joined the test org.

For those devices, the route that remains is to let the user import their earlier sessions, which you can allow as the administrator.